"Add the downstairs bathroom too," a homeowner writes while a renovation estimator's agent is still collecting tile and plumbing prices. The app holds such notes in a queue of its own until the agent finishes.

The queue can mostly go. A Claude Managed Agents session with async tools (beta, header `managed-agents-2026-04-01`) takes a `user.message` event while scripts and tool calls are open, without waiting for the session to go idle. The API accepts it at `requires_action` as well, though it still rejects a message in a few cases, so the app should handle a rejection.

Timing of the answer varies. The agent can read the note and respond before its scripts end, or it can read the note later. Its reply might not come until a script gives output.